**Different installation rules for plugins in one marketplace**

An administrator of Claude Desktop on 3P (third-party deployments) can treat one plugin differently from the rest of its marketplace. Every device should be updated beforehand, since older app versions keep their existing plugins and add none. The `allowedPluginMarketplaces` entry then needs `installationPreference` at `by_plugin`, or it gets dropped. Each plugin is named exactly as `marketplace.json` spells it, including letter case, with `*` covering the unnamed ones. Those names and their values form the `plugins` map.

```json
{
  "source": "git",
  "url": "https://git.example.com/plugins.git",
  "installationPreference": "by_plugin",
  "plugins": { "Reports": "available", "*": "not_available" }
}
```